A tour operator's finance mirror refreshes only the claude.ai chats whose `updated_at` moved since the last run. A guide fixed a wrong cost code last week, and the mirror still shows the old one.

A tag change might not alter `updated_at`, so this kind of incremental export from the Compliance API (Claude Enterprise) can miss it. The Activity Feed's `claude_chat_tags_updated` activity tracks tag changes. It lists only the IDs of the changed tag keys, prefixed `tkey_`, and never a key's text or a value.

Current values come from the `tags` object in List chats or Get chat messages, read with the Compliance Access Key. Turning a `tkey_` ID into text means getting the tag key by its ID with an Enterprise Admin API key that has the `read:project_tags` scope. Moving a chat into or out of a project doesn't record the activity.